**Choosing a Claude Code style from a list**

Someone who would rather browse the available styles than type a name or edit JSON can pick from a menu in Claude Code. Inside VS Code, on Claude Code v2.1.257 or later, the extension offers a list that covers custom styles too. It is reached by opening the command menu with `/` and choosing the entry named **Output styles**. Terminal users get their menu through the `/config` command, under the singular label **Output style**. The selected output style then governs the role, tone, and format of Claude's responses.